**Diagnosing a Compliance API 429 by the call that triggered it**

The endpoint that was refused narrows down why the Claude Compliance API answered 429. A call to the remote session endpoints may have hit their second budget, or the lower limit on listing with `order_by=updated_at`. Security posture requests face that endpoint's own lower limit. A project or file delete in the new projects experience may have drained the separate delete budget. Any of these calls may also have exceeded the shared 600 per minute. Fetching local session messages for a very large session can produce a 429 unrelated to rate limiting or organization limits, called "Server busy reading large transcripts".